**Who writes the compaction summary, and what does it cost in time?**

*Question:* I assumed compaction on the Claude API just drops old messages, or that my client has to summarize them. Which is it?

*Answer:* Neither. In a long session, compaction replaces older turns with a summary, and the model writes that summary on the server. Writing it is a generation like any other, so it takes time, and the main latency question is which turn has to wait for it. Afterward the model sees the summary in place of the original turns, so check recall on an eval. If your requests use a message thread (`thread`), check first whether the two features can be combined; where they can't, measure them as alternatives.